**Q: If the `k12-lesson-differentiation` skill makes three leveled worksheets from one lesson, what actually changes from one worksheet to the next?**

A: Only the scaffolding blocks and the extension blocks change. The skill, which is part of Anthropic's anthropics/k12-teacher-skills repository, adapts a lesson into below, at and above proficiency-level tiers. It defines the three tier documents in the `documents` array of a file called `differentiation.json`, alongside the teacher plan. The skill's rule R6 requires the same context and the same core tasks across tiers, so every student works on the same core tasks. A scaffold is a support placed before a task, and an extension is extra work such as the one written for the Above tier. Those two kinds of block are the only permitted differences.